**Where does `ant auth login` write its files?**

The `ant` CLI, Anthropic's command-line client for the Claude API, keeps OAuth profiles in the directory named by `$ANTHROPIC_CONFIG_DIR`. The default depends on your operating system:

| OS | Default directory |
|---|---|
| Linux, macOS | `~/.config/anthropic/` |
| Windows | `%APPDATA%\Anthropic` |

On Linux and macOS with `XDG_CONFIG_HOME` set, `ant` uses `$XDG_CONFIG_HOME/anthropic` instead.

Each profile is split across two files inside that directory. Its settings go in `configs/<profile>.json`, and its tokens go in `credentials/<profile>.json`. A profile called `work`, for example, would have `configs/work.json` and `credentials/work.json`. `ant auth status` shows the folder in use under `Config dir`.